An auto-mapping script at a warehouse robotics company pairs fields by similar names. It has matched `status` in an Anthropic record to `status_id` in the target schema, and a reviewer is about to approve the change.

That pairing should be rejected. The record is an `org_security_control_attestation_updated` activity from the Compliance API's Security posture activities. An attestation is a person's statement about a control, not the result of a check, so its `status` must not be mapped to `status_id` or to any pass or fail value.

The OCSF 1.6.0 mapping (OCSF is the Open Cybersecurity Schema Framework) copies `status`, the attestation's value, unchanged to `entity.data.status`:

```json
{ "entity": { "data": { "status": "completed" } } }
```

The value before the change, `previous_status`, is copied unchanged to `unmapped.previous_status`, and left out when it is absent or `null`.